**What `requires_action` no longer guarantees**

`requires_action` marks an idle event at which tool calls wait on your client in Claude Managed Agents (beta). When the session has async tools, which let the agent work while calls run, it isn't a freeze that lasts until the final answer arrives. The thread may return to `running` after a subset of your answers, or without any input from you. Messages need no queueing either: send them right away, even though calls remain open.